# Worked example: reading Interrupt hook input in Claude Code

The `Interrupt` hook event (Claude Code v2.1.335 or later) describes an interrupted turn with three fields: `source` says who stopped it, `reason` says why, and the optional `via` says where the interrupt came from. Working through a few cases shows how the values are assigned.

**Case 1: you press `Esc` while Claude is responding.** A person stopped the turn from the session's own terminal, so the input includes:

```json
{
  "hook_event_name": "Interrupt",
  "source": "user",
  "reason": "stop",
  "via": "terminal"
}
```

The reason `stop` also covers `Ctrl+C` or a stop request arriving while Claude works.

**Case 2: you press `Esc` at a permission prompt.** The key is the same, but `reason` becomes `permission_denied`, the value for any denial that ends the turn.

**Case 3: an Agent SDK program calls `interrupt()`.** The request doesn't say who sent it, and such requests get `source` `user`. The `via` value for a request from an app or service, an Agent SDK program included, is `client`.

**Case 4: a PermissionRequest hook sets `interrupt` to `true`.** Here `source` is `system`, which applies when a hook, plugin, permission check, or service stops the turn.

**Case 5: Claude in another session stops the turn.** The `source` is `session`.

**Case 6: you rewind to an earlier message.** The `reason` is `rewind`. Editing your prompt after Claude declines it produces the same value.

Whatever fits none of `stop`, `permission_denied`, or `rewind` is reported with `reason` `other`.